**When is it reasonable to skip the sandbox and run Claude's tool-calling code directly in my application?**

Choose that design, known as client-side direct execution, when three conditions hold. Your application can safely run arbitrary code, you want the smallest implementation, and Anthropic's managed programmatic tool calling offering doesn't fit your needs.

Programmatic tool calling is the pattern where Claude writes code that invokes your tools. In the client-side variant, your application runs that code locally with no sandbox around it, which is why the first condition matters. If security is critical and the managed offering still doesn't fit, self-managed sandboxed execution is the matching option. On a supported platform and model, with no need for your own execution environment, Anthropic-managed execution applies.